While reviewing a pull request for a gardening-advice chatbot, a developer leaves a comment: the Claude API calls never say what class of service they want. Is a setting missing, and will these calls be treated as second-rate?

Nothing needs to be added. The standard tier is the default service tier for all Claude API requests, and it is intended for both piloting and scaling everyday use cases. The API prioritizes standard tier requests alongside all other requests, with best-effort availability.

The tier that ranks above it, Priority Tier, is available only to organizations with an existing capacity commitment, and those commitments can no longer be purchased. Service tiers as a whole are legacy. If best-effort availability turns out to be too little for the chatbot and guaranteed capacity is needed, the developer should contact Anthropic sales.